**What Chat only changes in Claude Desktop**

**Chat only** is a value of the **Claude Desktop home** setting in Claude for Government. When it is in effect on a current version of Claude Desktop, users keep Chat, but without Advanced file analysis, and their Code sessions are unaffected. The app neither downloads nor starts the virtual machine that Cowork, its agentic workspace, uses. These users also are not shown the **Additional setup needed** card, which otherwise appears on Windows devices missing the Virtual Machine Platform feature.